Claude Platform on AWS serves the beta Delete a Memory endpoint at a regional host, `aws-external-anthropic.$AWS_REGION.api.aws`. The curl request is signed through the `--aws-sigv4` option with an AWS access key ID and secret access key. It also sends a session token in `x-amz-security-token` and a workspace ID in `anthropic-workspace-id`:

```bash
curl https://aws-external-anthropic.$AWS_REGION.api.aws/v1/memory_stores/$MEMORY_STORE_ID/memories/$MEMORY_ID \
    -X DELETE \
    -H 'anthropic-version: 2026-10-21' \
    -H 'anthropic-beta: agent-memory-2026-07-22' \
    --aws-sigv4 "aws:amz:$AWS_REGION:aws-external-anthropic" \
    --user "$AWS_ACCESS_KEY_ID:$AWS_SECRET_ACCESS_KEY" \
    -H "x-amz-security-token: $AWS_SESSION_TOKEN" \
    -H "anthropic-workspace-id: $ANTHROPIC_AWS_WORKSPACE_ID"
```